**Q: My MCP server shows a form with a username field. What exactly does my Claude Code hook print to fill it in, and how do I know what to name the fields?**

Your `Elicitation` hook, which runs when an MCP server asks for user input, should exit 0 and return `"action": "accept"` with the form values inside `content`. Take the key names from the request itself: the hook's input includes a `requested_schema`, and its property names are the keys that `content` must use. If the schema has a property called `username`, the output looks like this:

```json
{
  "hookSpecificOutput": {
    "hookEventName": "Elicitation",
    "action": "accept",
    "content": {
      "username": "alice"
    }
  }
}
```

The MCP server then receives `accept` together with your `content`, and Claude Code skips the dialog.